A deal team vice president reads a target profile and checks two things: whether past acquisitions show their prices, and whether the valuation looks ahead as well as back.

Both are governed by Data Integrity Rules in the tear-sheet skill of the partner-built S&P Global plugin (anthropics/financial-services repository).

Rule 7 says never to downgrade known transaction values. If the M&A tools return a deal value, it must appear in the output. Claude may write "Undisclosed" only when the tools genuinely return no value for that transaction.

Rule 9 concerns forward multiples, labeled NTM (next twelve months). If the tools return both trailing and forward valuation multiples, both must appear. The skill's reason is that forward multiples are the primary valuation reference for equity research, IB/M&A and corp dev audiences.